**Q: With the Tella connector, I assume I have to look up timestamps before Claude can cut a section out of my video. Is that right?**

No. The Tella connector, which brings a Tella video library into Claude, supports editing by transcript. According to Tella's listing in the Claude marketplace, you can say something like "cut the part where I talk about pricing" and Claude finds that section and removes it. The request names the topic instead of a time.

You can also cut a section by quoting the transcript's words. The connector's tool list includes `cut_clip_by_transcript` alongside `cut_clip`.